**I'm new to this. I opened a DM with Claude in Slack and it showed me some channels with buttons. What are those for?**

That is Claude Tag's welcome message, the introduction Claude posts when a member first opens a direct message with it in Slack. The message suggests a few public channels, and each suggestion has an **Add to channel** button. Selecting the button makes Claude join that channel.

Claude carries out the join with its own `channels:join` permission, so Slack's audit log will list the Claude app with no inviter and won't show that you selected the button. If your admins want joins attributed to a person, use `/invite @Claude` in the channel instead.